Pitch is a plugin listed in the Claude marketplace at claude.com/marketplace/plugins/pitch. It lets users create, edit and share presentations from Claude, and afterwards see who engaged with them. The listing's one-line summary of Pitch reads: "Create, edit, and share presentations, then see who engaged with them". The marketplace page has an "Add to Claude" link, which opens in a new tab.